**Q: Benchmarking fast mode on Claude Opus 5.5. Which latency metric should move, and can I stream?**

Measure output tokens per second (OTPS), the rate at which the model generates its response. That is the number fast mode raises, by up to 2.5x over standard speed. Its benefit does not apply to time to first token (TTFT), the wait before the first piece of output arrives, so a benchmark that records only TTFT is looking at the wrong metric.

Streaming is fine. Fast mode is compatible with streaming messages, where the response is delivered as it is generated, and streaming is where the OTPS gain is most visible. In your harness, record TTFT and OTPS as separate figures and compare OTPS between standard requests and Messages API requests that set `speed: "fast"`.